**Should our Claude policy cover every department before launch?**

*I've written plenty of nonprofit policies, and my habit is to get every team and scenario covered before publishing. Any reason to treat our AI use policy for Claude differently?*

Yes, two reasons. Holding out for one comprehensive policy is how organizations stall, and the next Claude product update would reopen it anyway. On either the Team or Enterprise plan, start where the need is clearest: one program team, one type of data, or one connector (a link that lets Claude read from a system such as Google Drive or Slack). Add to the policy as staff bring you new use cases and as Claude changes.